Months after a food-truck festival ended and its planning agent's notes were permanently retired, the organizer asks for the vendor layout back. The developer also recalls that an old API key once slipped into one of the notes. Is the retired set now locked away completely?

It is not. The notes are in an archived Claude Managed Agents memory store (public beta), a collection of small text files called memories. After `archive`, the API still permits four things: reading the memories, deleting them, redacting past versions (the immutable `memver_...` snapshots made on each change) and deleting the store.

The developer can read the layout, then delete the memory that held the key and redact its affected versions. Archiving blocks the other direction: memories can't be created or updated, the store can't be updated or attached to new sessions, and no unarchive exists.